Invited to speak at a local meetup about a yoga studio's class-finder bot, a developer wants one slide explaining how Claude came to act as a helpful assistant, with a reference the audience can follow up.

The technique to name is RLHF, reinforcement learning from human feedback. Claude has been trained using RLHF to be a more helpful assistant. In this method, people rank two or more example texts, and reinforcement learning encourages a pretrained language model to prefer outputs resembling the higher-ranked ones. Claude, built by Anthropic, is based on a large language model that has been both fine-tuned and trained using RLHF.

For the reference, Anthropic gives more details in its paper on RLHF at https://arxiv.org/abs/2204.05862. The developer puts the definition, the ranking step, and that link on the slide.